**Q: Can third-party apps run up charges on our Claude plan if staff sign in with their Claude accounts?**

No. An app that a user signs in to with their Claude account can't use your organization's Claude Team or Enterprise plan, and it can't bill that plan either. Signing in to other apps with Claude, which is in beta, gives the app identity information only: an ID, when and how the user last logged in to Claude, and the user's name and email address if the app asks. If ten employees sign in to the same outside app this way, none of those sign-ins gives that app a way to draw on or charge your plan.